**Troubleshooting: blocked hosts in Claude Desktop for Claude for Government**

When Claude Desktop is connected to Claude for Government but part of it falls short, compare the network allowlist with the hosts that each feature uses. Required egress paths, named below, is the list of hosts for Claude Desktop, grouped by purpose.

**Connector icons, artifact previews or connector widgets are missing.**
These come through the hosts grouped under Non-essential services in Required egress paths, among them `www.claudeusercontent.com` and `www.google.com`. With that traffic blocked, the app still runs, only without icons, the preview frame and the interactive widgets that some connectors display. Allow the hosts if you want those elements.

**A device lacks a component that Chat, Cowork or Code needs.**
Check access to `downloads.claude.ai`. The app fetches two things from it: the agent helper, required by Chat, Cowork and Code alike, and the Cowork workspace, required by Cowork tasks and by Advanced file analysis in Chat. A download happens any time the device does not hold the version that the app needs. The offline installer includes both components.

**The network blocks an update feed host.**
On macOS and Windows, the hosts under Auto-updates in Required egress paths must be allowed while automatic updates are on. When a feed host on that list is blocked, allow `releases.claude.com` instead, and ask a tenant administrator or organization owner to turn on **Check for updates on releases.claude.com** on the Config page.

**A tool or connector cannot reach its destination.**
Confirm that the network allows every host added to Allowed network hosts (package registries, for example), the address of each connector configured on the Config page, including Microsoft 365 if that connector is set up, and the telemetry collector if one is set.